Testing an AI security server on one department before the rest of a Claude Enterprise organization comes with two catches in Inference hooks: every excluded role has to be removed first, as exclusions can't coexist with selected roles, and administrators set to **Primary owner** or **Owner** go uninspected during the trial. Roles are first chosen in a dialog box and adjusted afterward in the selector beneath **Inspect**. The setup is **Limit by role** turned on with **Inspect** at **Only selected roles**.